**Worked example: resolving connector access for a member with two custom roles**

Priya belongs to a Claude Enterprise organization, her role is set to "Custom," and her groups give her two custom roles, Support and Engineering. We want her options for three tools on the Jira connector, called A, B, and C here. Access is evaluated in four layers, in a fixed order.

**Layer 1: role grants.** Each role sets each tool to Always allow, Always ask, or Blocked.

| Tool | Support | Engineering |
|---|---|---|
| A | Blocked | Always allow |
| B | Always ask | Always allow |
| C | Always allow | Always allow |

**Layer 2: across her roles.** Connector permissions are additive, as capabilities are, so the most permissive grant per tool wins. All three tools come out as Always allow. Support's block on A doesn't restrict her.

**Layer 3: organization-wide tool policy.** The per-tool policy under Organization settings > Connectors is the ceiling. Suppose it sets A to Always allow, B to Always ask, and C to Blocked. Claude takes the stricter of the policy and the role grant, which gives Always allow for A, Always ask for B, and Blocked for C. Both roles allowed C, but role grants can't widen access past the policy.

**Layer 4: her own setting.** The result so far is Priya's effective ceiling, which limits her personal per-tool approval menu:

- Tool A offers "Always allow," "Needs approval," and "Blocked," plus "Always ask" if that option is available.
- Tool B loses both "Always allow" and "Always ask," leaving "Needs approval" and "Blocked."
- Tool C is grayed out.

This covers the four common layers; Claude Code and Claude Cowork each add a further check.